**Knowing when a Managed Agents tool call needs confirmation**

Two situations involving tools can pause a session in Claude Managed Agents (beta): the agent calls a custom tool, or a call needs approval under a permission policy. Both follow the same sequence. The client reads the permission outcome on the call, and when it is `ask`, replies with `user.tool_confirmation`. That outcome is in `evaluated_permission` (`EvaluatedPermission` for C# and Go, `evaluatedPermission` for Java and PHP). The call itself reaches the client as `agent.tool_use`, `agent.mcp_tool_use` or `agent.custom_tool_use`.